The OAuth 5-Minute Preflight Runbook in the partner-built Zoom plugin for Claude matches four Zoom OAuth flows to their uses. S2S, with grant type `account_credentials`, is for backend automation on your own account. User OAuth, with grant type `authorization_code`, is for acting on behalf of users. Device flow is for browserless devices, and client credentials are for chatbot-only scenarios. The runbook warns that a wrong flow choice causes scope and token errors later.